Engineers at Amara's company start Claude Code through a launcher that her tooling team built, and the launcher has its own command for picking up an earlier session. When a session ends, the hint that Claude Code prints on exit doesn't mention that command, so people bypass the launcher. Amara has been reminding them in chat.

Claude Code 2.1.323 (November 12, 2026) added `CLAUDE_CODE_RESUME_HINT_COMMAND` for this arrangement. A program that starts Claude Code can set it to have the exit hint name that program's own resume command.

Amara changes the launcher so that it sets `CLAUDE_CODE_RESUME_HINT_COMMAND` whenever it starts Claude Code, and makes sure that the team runs 2.1.323 or later. Engineers then see the launcher's resume command in the exit hint.